# Life of a deployment: the riv2025-long-horizon-coding-agent-demo stack, stage by stage

This sequence traces what happens around the AWS CDK stack in the archived repository anthropics/riv2025-long-horizon-coding-agent-demo, using procedures from its infrastructure README.

**Stage 1: an environment is deployed.** A command such as `cdk deploy -c environment=dev` creates the stack. If the deploy fails, the README says to check `cdk bootstrap`, verify credentials with `aws sts get-caller-identity`, confirm that `cdk --version` reports 2.115.0 or later, and clear the cache with `rm -rf cdk.out` followed by `cdk synth`.

**Stage 2: the image is shipped.** Once the Anthropic API key has been set, the Docker image is built from the project root, tagged with the EcrRepositoryUri stack output and pushed to ECR.

```bash
docker build -t claude-code-agent:latest .
ECR_URI=<EcrRepositoryUri>
docker tag claude-code-agent:latest $ECR_URI:latest
aws ecr get-login-password --region us-east-1 | \
  docker login --username AWS --password-stdin $ECR_URI
docker push $ECR_URI:latest
```

**Stage 3: the service picks up the image.** A forced deployment makes the ECS service use it.

```bash
aws ecs update-service --cluster <EcsClusterName> --service <EcsServiceName> --force-new-deployment
```

**Stage 4: the stack evolves.** Resources are edited or added in `lib/claude-code-stack.ts`, previewed with `cdk diff` and applied with `cdk deploy`. The README illustrates this with an SNS alert topic, created with `new sns.Topic(this, 'AlertTopic', ...)` and wired in through `memoryAlarm.addAlarmAction(new cdk.aws_cloudwatch_actions.SnsAction(alertTopic))`.

**Stage 5: more environments are added.** Staging and prod are deployed as separate stacks by changing the `environment` value. Each receives a separate ECS cluster, a separate EFS filesystem, separate log groups and isolated resources.